A first draft for a law school clinic draws on two inputs: the facts of the client's case and the settings of the clinic. Case notes or an intake summary supply the facts. The settings, meaning practice areas, templates for each practice area, supervision style, and a jurisdiction made up of state, local court and any ingested local rules, are held in `~/.claude/plugins/config/claude-for-legal/legal-clinic/CLAUDE.md`. Claude is instructed to load that file by the draft skill of the legal-clinic plugin in Anthropic's claude-for-legal repository.